**We run SSO with just-in-time provisioning on our Claude Console org. Can we layer organization discovery on top, and would it change our provisioning?**

You can't combine them. Organization discovery, which lets people find and join a Console organization when they sign up with a business email address, isn't available for Claude Console organizations that have single sign-on (SSO) enabled.

Because the feature doesn't apply to an SSO organization, it doesn't alter your setup. Your existing provisioning settings remain unchanged, and that includes your just-in-time provisioning. If you decide you want organization discovery instead, SSO must be turned off first, and an Admin then has to enable discovery.